`find_standard_statement`, the Learning Commons Knowledge Graph tool for looking up academic standards, can come back empty on a code search. According to the `k12-lesson-differentiation` skill, the probable cause is that the code's format doesn't match the format used in the graph. The skill's remedy is to fall back to a keyword search:

```
find_standard_statement(keywords=["<word or phrase>", "<word or phrase>", …], academicSubject="<subject>")
```

Keyword results include real `code` values, which reveal the correct format. Claude can then use that format to retry the code search.